**Q: How does a Claude Managed Agents agent actually get at its memories? Do I define a special recall tool?**

No special tool is involved. You attach a memory store (a workspace-scoped collection of persistent text documents, in public beta) through the session's `resources[]` array when creating the session. The store is mounted into the session's container as a filesystem directory, and the agent reads and writes it with the ordinary file tools. A system-prompt note tells the agent that the mount is there.

In Python, with an existing `agent`, `environment` and `store`:

```python
session = client.beta.sessions.create(
    agent=agent.id,
    environment_id=environment.id,
    resources=[
        {"type": "memory_store", "memory_store_id": store.id}
    ],
)
```